**Q: My script adds up all tokens from each Claude API call, multiplies by the input price, and averages per request. What's wrong with that as a baseline?**

Two things. First, roll up your logged `usage` objects per task, not per request, because Claude API spend is optimized as cost per completed task. Second, tokens do not share a single price. Four counts are priced separately, each at its own rate:

- regular input
- cache writes
- cache reads
- output

Sum each count across the requests that belong to a task, price each sum, and add the results. Take the rates and multipliers from the pricing page, not from memory; the cache read rate differs by model. Since the logs already exist, this baseline costs nothing.